Documents, images and text can all be sent as user content right after a deployment creates a session. In the Anthropic Terraform provider they are expressed with the optional block attributes `document`, `image` and `text`, placed in a list named `content`. That list belongs to `user_message`, one of the `initial_events` on the `anthropic_beta_deployment` resource.

```terraform
user_message = {
  content = [
    { document = { source = { file = { file_id = "..." } } } },
    { text = { text = "Summarize this document." } },
  ]
}
```